**The `/` menu, `/help` and unreadable frontmatter**

The `/` menu and `/help` in Claude Code both changed in version 2.1.359, dated January 5, 2027, in how they present a skill or command whose frontmatter, the metadata block at the top of its file, can't be read. Previously they showed only the first heading of that skill or command. After the change, they say that the frontmatter couldn't be read.